**Q: Way too many yellow comments from Code Review. Can I limit them?**

Those are 🟡 Nit comments, and you can cap how many a single review posts. Add an instruction to `REVIEW.md`, the file at your repository root that holds review-only instructions for Claude Code's Code Review:

```markdown
## Cap the nits

Report at most five Nits per review.
```

A cap like this keeps reviews actionable. The file is freeform Markdown, so the wording and the number are yours to choose, and five is an example. Merge the file and then protect your default branch, because some `REVIEW.md` instructions need the root file on a protected default branch.